**Q: Can I attach a memory store to a Claude Managed Agents session that's already underway?**

Not according to the `AGENTS.md` of Anthropic's "Ship Your First Managed Agent" workshop, in the anthropics/cwc-workshops GitHub repository. It states: "Memory stores attach when a session is created, not afterwards."

In that workshop, memory stores arrive in Part 3, where they hold the team's history and the agent's own notebook. The memory resources are among the small additions that the coding agent makes to an earlier function, `start_session()`. The same file also notes that sessions already running keep what they started with, so a new session is the way to see a change such as a freshly seeded store.